# Code review: token checks in a Claude Tag gateway

**Context.** The change adds verification to a gateway for Claude Tag's Federated agent access. A gateway is a service the customer runs: it verifies Anthropic's identity token, maps the agent to permissions, and forwards requests to internal systems with its own credentials. The team started from the sample at github.com/anthropics/claude-tag-wif-gateway-sample.

**What is already covered.** The earlier code validates the signature against Anthropic's published public keys and the issuer, which together show that Anthropic issued the token. It also validates the audience, showing the token was meant for this gateway, and the expiry, showing it is fresh.

**Blocking issue.** The fifth check, on the subject, is too loose. In this Python, `subject` holds the verified token's subject:

```python
allowed = subject.startswith("wimse://identity.anthropic.com/org/")
```

Any Claude Tag organization's subject passes this test. All organizations' tokens come from one issuer, so the first four checks can succeed for a token that belongs to someone else. The subject is what names the organization, and every connection type requires checking it.

**Minimum fix.** Match the full Subject prefix, including `/agent/`, with `ORG_ID` set to your organization ID:

```python
prefix = f"wimse://identity.anthropic.com/org/{ORG_ID}/agent/"
allowed = subject.startswith(prefix)
```

A gateway may pin `iss` and `tenant` instead, because `tenant` carries the same organization ID.

**Strongest fix.** Accept only the exact subjects of your own agents:

```python
allowed = subject in OWN_AGENT_SUBJECTS
```

**After merging.** Anthropic does not review gateways. When you connect this one, use the console's connection check, which confirms that the gateway rejects a token whose subject isn't your organization. Verify everything else yourselves.